**Q: I'd like to match the look of the TRES Finance Reconciliation Gaps dashboard. What theme and typefaces does it use?**

The HTML dashboard of the tres-recon-gaps skill, part of the TRES Finance plugin for Claude Code, has a dark financial theme. The background is `#0d0f12`, surface cards are `#13161b`, and primary text is `#e8eaed`. Three fonts are loaded from Google Fonts, each with its own job:

- Syne, at weight 600-700, is for display text and headings.
- DM Sans, at weight 300-500, is for body and UI text.
- IBM Plex Mono, at weight 400-500, is for numbers and addresses.

If the fonts are unavailable, the page falls back to system-ui.